Token counts from your own Claude API responses are the basis for budgeting a legal summarization job. Summarize a few of your documents, then multiply each response's token counts by the rates listed for that model, such as Claude Opus 5.6, on the Pricing page. Average the resulting costs and scale that average to the full number of documents. This step matters because output length varies by document and from run to run.